# Worked example: deciding whether to delegate a quarterly analysis

Rio is the program director at Valley Veterans Services. Every quarter he analyzes program attendance alongside employment outcomes: he calculates participation rates, tracks monthly changes, and determines whether attendance correlates with job placement success. The work takes him hours, and he wants to know whether he can trust an AI tool such as Claude with it.

His question is one of Delegation, the competency in the 4D Framework for AI Fluency that concerns which work belongs to humans, which belongs to AI, and how to split tasks given one's goals and the AI's capabilities. Rio wants to interpret the results himself and hand off the data cleaning and formulas.

Trust has to be tested, because Claude occasionally produces plausible, confident-sounding information that is wrong, especially with specific facts or niche topics. For high-stakes work the safeguards are to verify key facts independently, ask Claude to cite sources or indicate its confidence level, and enable web search for current information.

For data analysis, Rio uses the delegation diligence loop:

1. He picks an analytical task he does regularly.
2. He finds past data he has already analyzed, in this case last quarter's.
3. He works with the AI to reproduce that analysis and evaluates what works and what doesn't.
4. He refines his approach and tests again.

Refining relies on Description, the competency of communicating with AI by clearly defining outputs, guiding its process and specifying desired behaviors. If the AI matches Rio's known results, he knows how to use it and can trust it for similar future tasks. If it can't, he has learned that he shouldn't delegate this task.